**We route between Opus and Sonnet models. Which IDs work with Linked billing on the Claude API?**

Linked billing, currently in beta, supports eleven models across those two families.

Opus: `claude-opus-5-6`, `claude-opus-5-5`, `claude-opus-5`, `claude-opus-4-8`, `claude-opus-4-7`, `claude-opus-4-6` and `claude-opus-4-5-20251101`.

Sonnet: `claude-sonnet-5-6`, `claude-sonnet-5-5`, `claude-sonnet-5` and `claude-sonnet-4-6`.

Compare your router's model table with these IDs character by character. The Opus 4.5 entry is the dated ID `claude-opus-4-5-20251101`, while the other ten carry no date suffix. Whichever model you pick, a request that sends `billing_policy` needs the beta header `user-profiles-billing-2026-10-01`.